`stable_subject` is a field of an `auth.issuers` entry on a self-hosted Claude Managed Agents server, with default `false`. It applies only if `subject_claim`, the claim that identifies the caller, names something other than `sub` or `oid`. Setting `true` confirms that your provider never changes a person's value of that claim and never gives it to someone else. The server doesn't check this. With `false`, agent tokens, which the server's agent identity feature signs, omit the `actor_sub` and `actor_iss` claims.